A pottery studio's glaze-recipe assistant stores notes in a folder, and the developer answers folder requests with a raw recursive dump. Dotfiles appear, nesting runs five layers deep, and sizes are byte counts.

The Claude memory tool, which the application implements client-side, has a recommended result for a `view` of a directory. It starts with a header line, then lists the directory itself, then its entries:

```text
Here're the files and directories up to 2 levels deep in {path}, excluding hidden items and node_modules:
{size}\t{path}
{size}\t{path}/{filename1}
{size}\t{path}/{filename2}
```

A tab character separates each size from its path. Sizes are human-readable, such as `5.5K` or `1.2M`. The listing stops at 2 levels deep and omits `node_modules` and any file starting with `.`. Different strings are permitted if the application needs them, because Claude reads whatever text the result contains.